A backend engineer at a video-captioning startup uses Claude through the company's AWS account. He wants to see what request and token caps are set for his team's workspace, but the script he copied from a friend points at `api.anthropic.com`, and he isn't sure which address applies to him.

For Claude Platform on AWS, the List Workspace Rate Limits endpoint (in the beta API reference) is a GET request to this URL:

```
https://aws-external-anthropic.$AWS_REGION.api.aws/v1/organizations/workspaces/$WORKSPACE_ID/rate_limits
```

The AWS region is part of the hostname, between `aws-external-anthropic` and `api.aws`, so he sets `AWS_REGION` before running the call. The path after the host matches the one used at `api.anthropic.com`, and `WORKSPACE_ID` holds the ID of the workspace to inspect. Changing the address alone is not the whole job: on AWS the request is signed with AWS SigV4 credentials instead of carrying an Anthropic API key as a bearer token.